# Identity First: The Structure of Anthropic's Zero Trust Guide for AI Agents

Anthropic's guide "Zero Trust for AI Agents" opens its implementation guidance with an argument about posture. An organization that confines itself to identifying and mitigating today's threats stays reactive, always chasing the next exploit. In Anthropic's view, agentic solutions built on Zero Trust principles, an approach in which access is verified rather than assumed, stand on firmer ground.

The principles are arranged in three capability tiers named Foundation, Enterprise and Advanced. They are cumulative. Every tier builds on the one beneath it, so a team advancing from Foundation to Enterprise strengthens the controls it already runs and does not replace them.

Among the capabilities, identity and authentication come first, because the guide treats them as the base for every other security capability. Three things fail without verifiable identity: access controls cannot be enforced, audit trails cannot be maintained, and actions cannot be attributed to a specific agent. Agents that lack distinct identities operate in what the guide calls an "attribution gap". In that gap it becomes impossible to enforce Least Agency, the principle that an agent receives only the access its specific function requires.

Two qualifications apply to all of the guidance. The countermeasures rely on the infrastructure and services that surround an agentic deployment. And although each capability described exists today, the tooling and its adoption are still maturing. Anthropic expects the tiers to shift as the field evolves, with Advanced becoming the Enterprise standard and Enterprise becoming Foundation.